**Q: We route Claude API traffic across several models. What's the per-model rule for switching thinking off?**

No single value works everywhere. The models fall into four groups:

- **Opus 4.8 and Opus 4.7** accept `thinking: {type: "disabled"}`.
- **Claude Opus 5 and Claude Haiku 5.5** accept `disabled` only when `effort` is `high` or below. At `xhigh` or `max` the request returns a 400.
- **Claude Sonnet 5.5** rejects `disabled` and takes `thinking: {type: "between_tools"}` as its off setting.
- **Claude Opus 5.5, Claude Opus 5.6, Claude Sonnet 5.6, Fable 5/5.1/5.2 and Mythos 5/5.1/5.2** answer `disabled` with a 400 whatever the effort level.

Have your router pick the `thinking` value from the target model. For Claude Opus 5 and Claude Haiku 5.5, make it check the effort level as well.